**One of our MCP servers exposes 40 tools, has no sign-in, and is reachable from the whole office LAN. It's behind a Claude Enterprise MCP tunnel, so is that Anthropic's concern or ours?**

Yours. Your organization is responsible for all content and traffic that transits the tunnel, and your setup misses three of its duties:

- **Sign-in:** Require OAuth on each MCP server. The tunnel doesn't authenticate to your servers, and Claude can call a route on behalf of any member.
- **Tools:** Limit each server to the tools that its purpose requires.
- **Network:** Restrict network access to both the proxy and the MCP servers. The proxy doesn't authenticate its caller, so any process that reaches it can reach your servers.

Keep an MCP server with no sign-in on a port that has no route.